**The dd-checklist Skill: Purpose and Structure**

Anthropic's GitHub repository anthropics/financial-services bundles skills by financial-services vertical, and its private-equity vertical plugin includes a skill named dd-checklist. The skill is a set of instructions for Claude on generating and tracking due diligence checklists. Each checklist is tailored to the target company's sector, the deal type and the deal's complexity, and it covers all major workstreams with request lists, status tracking and red flag escalation.

Three situations call for the skill: kicking off diligence, organizing a data room review, and tracking items that are still outstanding. Its description names the phrases that trigger it: "dd checklist", "due diligence tracker", "diligence request list", "what do we still need" and "data room review".

The workflow has five steps in a fixed order:

1. Scope the diligence.
2. Generate workstream checklists.
3. Track status.
4. Maintain a red flag summary.
5. Produce the output.

The second step sorts the work into seven workstreams, meaning subject areas that each have their own list of items. Five are listed without any condition: Financial, Commercial, Legal, Operational and HR / People. The other two carry a qualifier. IT / Technology diligence is for tech-enabled businesses, and Environmental / ESG diligence is included where applicable.

The repository's README sets a limit on everything it contains. Nothing in it constitutes investment, legal, tax or accounting advice, its agents draft analyst work product for review by a qualified professional, and every output is staged for human sign-off.